Real user prompts ask a coding model to do several things that a well-defined eval problem does not: work out what problem the user has and is trying to convey, identify the root cause, fix it, validate the fix and report back. That is the view of Nate Schmidt, who works on evals at Cursor, as Anthropic reported in July 2026. His team regards correctness as table stakes and grades whether the request was understood when it runs a new model through CursorBench.